Daniel leads a small product team and assumes that an assistant in a chat thread can only send text, so he keeps building charts and filing tickets by hand. Claude Tag, which is Claude working inside a workspace's channels and threads, replies in whatever form suits the task. It can post a message in the thread like any teammate. It can attach a file or chart with a note on the sources behind it. It can make an interactive page that anyone with access to the channel can open. It can keep any of these updated in place over time. And where an admin has connected a tool to the channel, it can do the work there, such as opening a pull request, filing a ticket or updating a record, and post the result back in the thread. Daniel tags Claude and describes what he needs.